**Hi all! Our team runs a lot of agent sessions on Anthropic's API platform, and I'm curious whether there's a record of when they get started or cleaned up. Does anything track that?**

Yes, the Claude API's compliance activity feed does. Call `GET /v1/compliance/activities` and look for the agent session types. A new session is recorded as `platform_agent_session_created`, an archived one as `platform_agent_session_archived`, and one deleted from the API platform as `platform_agent_session_deleted`. All three identify the session through a required `session_id` string in the form "session_01HX...". Those three aren't the whole set: the feed has further session types, such as `platform_agent_session_updated` for updates and `platform_agent_session_resource_added` for attached resources.